**Q: Doesn't Headstart bill by the hour?**

It doesn't. Anthropic's case study on Headstart, an AI-native software development company, says it operates on a flat-fee model rather than hourly billing. The speed Headstart gains from Claude is what makes that possible, according to the case study: the company quotes timelines 10x faster than industry standard, and it finished one project in two weeks against a client CTO's estimate of 4-8 months. With flat fees, Headstart passes those efficiency gains on to its clients.